**Unified Claude: the default-on change for Claude Enterprise**

Unified Claude, the combination of chat and Claude Cowork, was turned on by default by Anthropic for eligible existing Claude Enterprise organizations. The default applied where admins had not turned unified Claude on or off. Three kinds of organization kept their current experience: those with HIPAA, those with customer-managed encryption keys, and those with zero data retention for Claude Code.